**Configuring MCP tools on a Bedrock agent in Terraform**

The Anthropic Terraform provider, which is in public beta, manages a Managed Agents agent on Amazon Bedrock through the `anthropic_beta_bedrock_agent` resource. One kind of entry in its `tools` list is `mcp_toolset`, which configures the tools that come from a single MCP server. Its `mcp_server_name` must match a server name from the agent's `mcp_servers` array.

Configuration has two layers. The broad layer is `default_config`, which holds two optional attributes: the Boolean `enabled`, which says whether tools are enabled by default, and `permission_policy`, the default permission policy for tools from that server.

The narrow layer is `configs`, a list of per-tool overrides. Every entry must carry `name`, a string of 1-128 characters that identifies the MCP tool being configured. An entry may also set its own `enabled` and its own `permission_policy`, and each of these overrides the `default_config` setting for that tool.

In both layers, `permission_policy` accepts three optional attribute objects: `always_allow`, `always_ask` and `auto`. The schema lists no fields inside any of them. This fragment uses placeholder server and tool names:

```terraform
tools = [{
  mcp_toolset = {
    mcp_server_name = "example-server"
    default_config = {
      enabled           = true
      permission_policy = { always_ask = {} }
    }
    configs = [{
      name              = "example_tool"
      permission_policy = { always_allow = {} }
    }]
  }
}]
```

Here the server's tools fall under `always_ask` by default, while `example_tool` has `always_allow` because its entry takes precedence.